**Enterprise Frontier Safeguards: effects on a linked workspace**

Enterprise Frontier Safeguards (EFS) changes how a workspace behaves on Claude Platform, and a platform should review those changes before creating a workspace linked to one of its customers. Among them, Access Transparency is switched on for the workspace for good. EFS also comes with a rule against protected health information, which belongs in the same review ahead of creation.